`self` is the roster entry type, written `{"type": "self"}`, through which a Claude Managed Agents (beta) coordinator spawns copies of itself. The coordinator is the agent that delegates within a session, and the roster lists whom it may delegate to. Each copy takes a self-contained sub-task and reports back, and the coordinator combines the reports. Model, system prompt and tools are the same on a copy as on the coordinator. The single difference is that a copy has no ability to delegate further.